Copying a paragraph from a sister project seemed harmless. The developer of a comic-book cataloging app pasted in a note saying that prompt storage follows Anthropic's Claude API policy. The sister project uses Claude Models on Google Cloud (Anthropic managed), while the cataloging app uses Claude Models on Google Cloud (Google managed).

The note is true for the sister project only, because the two variants have different data processors. On the Anthropic managed variant, Anthropic is the processor and the retention policy matches the first-party Claude API. On the Google managed variant, the cloud provider fills that role. Its equivalent controls are set out in that platform's data retention and compliance policies, not in Anthropic's Claude API retention policy. The developer removes the pasted paragraph and rewrites it from the Google managed platform's own policies.